`voyage-multimodal-3` produces embeddings in one size only, 1024 dimensions, and has a 32,000-token context length. This multimodal embedding model from Voyage AI by MongoDB vectorizes interleaved text and content-rich images, such as screenshots of PDFs, slides, tables, figures, and more. Use `multimodal_embed()` to call it instead of `embed()`. It is the previous generation of `voyage-multimodal-3.5`, the newer model that includes video support and offers 256, 512, and 2048 dimensions alongside a 1024 default.